**`JsonSchemaLocalValidation.NO` as a compatibility switch**

`JsonSchemaLocalValidation.NO`, from `com.anthropic.core`, tells the Claude Java SDK to skip its own check of a structured outputs schema. It is meant for compatibility issues: an outdated SDK version might refuse a schema locally even though the API's remote validation would accept it.

```java
import com.anthropic.core.JsonSchemaLocalValidation;

// BookList is the class that describes the response
.outputConfig(BookList.class, JsonSchemaLocalValidation.NO)
```

The API still validates the JSON schema when it receives the request.